**An `errored` batch result caused by async tool elements**

When a request in a Claude API batch ends as `errored`, check whether it declares the wait tool in `tools` or has a `tool_result` block that sets `status`, such as `"running"`. Both elements belong to one Messages API feature, which lets Claude keep working while a slow custom tool runs. That feature, async tools, is not available in batch processing.